What matters is the `user` message that comes straight after Claude's tool call. If the `tool_result` block in it has `status: "running"`, the Messages API treats the call as unfinished, and the conversation can move on. Completing the work on your side doesn't close the call: it remains running until a final result (any `tool_result` lacking `status: "running"`) appears in `messages`. A call that begins this way is an async call, part of the async tools feature available on select models such as Claude Haiku 5.5.